The organization's audit log, read through the Compliance API, records only some Claude Tag deletions. It records disconnecting a Slack workspace or an Enterprise Grid, and removing a channel's scope (the channel's Claude Tag settings entry). It doesn't record deletions that start in Slack, such as deleting a channel or uninstalling the app. A member's **Disconnect** in the **Home** tab is absent too, as are sessions deleted by the **Retention period for Claude Tag sessions** setting.